During a trial of Claude in Chrome, the browser extension through which Claude works on websites, an Enterprise organization may want only some employees to be able to install it. The means for that restriction are usually already available, because most Enterprise organizations manage Chrome extensions today. Admins can rely on that existing Chrome extension management to restrict installation to the pilot group.